**Claude Code memory and verification tools**

`CLAUDE.md`, `/memory`, `/dream` and `@claude` in PRs (pull requests) are Claude Code's key memory tools. The Chrome extension, `/simplify` and the Desktop app are its key verification tools, where verification means giving Claude a way to check its own output. `/simplify` is a bundled skill that ships with the Claude Code CLI.